A nonprofit's volunteer coordinator asks Mateo, who maintains their scripts, to make sure new program leads can run their own Zoom calls. Mateo sees that each account is created with a number and needs to know which number allows hosting.

That number is the user type. The Zoom plugin's "User and Meeting Creation Chain" guide lists four values:

| Type | Value | Description | Can host? |
|---|---|---|---|
| Basic | 1 | Free user | Limited |
| Licensed | 2 | Paid license | Yes |
| On-prem | 3 | On-premise deployment | Yes |
| None | 99 | No license | No |

Licensed (2) and On-prem (3) users can host, Basic (1) users have limited hosting, and None (99) users cannot host. The guide's own chained example creates a Licensed user by passing `type: 2` to `createUserAutoActivate`, and Mateo does the same for the program leads.